**A new setting that hasn't shown up yet**

Priya supports the laptops at a mid-sized architecture firm. She has just changed the configuration on a designer's machine, where Claude Desktop is deployed on third-party (3P) inference. The designer closed the chat, clicked around, and reported that nothing looked different, so Priya started rechecking her values for typos.

The values may be fine. In Claude Desktop on 3P, configuration on a device takes effect at launch, so a launch is the step that applies a change. Priya should have the designer fully quit the app and then reopen it. The same habit holds after any change to a device's configuration: make the edit, quit Claude Desktop completely, start it again, and only then test whether the new setting works.